**Finding out when a background agent is blocked or done**

Two moments in the life of a background session in `claude agents` started to trigger a hook in Claude Code version 2.1.198, released July 1, 2026: the point at which the session needs input and the point at which it finishes. The hook fired was `Notification`, with `agent_needs_input` for the first case and `agent_completed` for the second.